**Q: Where does the Telegram plugin keep its settings? I want a separate bot per project.**

By default, the Telegram plugin from Anthropic's claude-plugins-official repository uses `~/.claude/channels/telegram` as its state directory, the folder for the bot token and access policy. That location can be overridden for multi-bot or per-project setups. The `/telegram:configure` skill works out the path before doing anything else:

```bash
echo "${TELEGRAM_STATE_DIR:-${CLAUDE_CONFIG_DIR:-$HOME/.claude}/channels/telegram}"
```

`TELEGRAM_STATE_DIR` has priority, and when it is set its value is the whole path. Without it, the skill appends `/channels/telegram` to `CLAUDE_CONFIG_DIR`. When neither variable is set, the base falls back to `$HOME/.claude`. The skill then uses the printed path for all of its later steps.